The `catalyst-calendar` skill in Anthropic's anthropics/financial-services repository defines its calendar view as a table with seven columns: Date, Event, Company/Sector, Type, Impact (H/M/L), Our Positioning and Notes. The template indicates the values for two of them. Type takes Earnings/Corp/Industry/Macro, and Our Positioning takes Long/Short/Neutral.

```
| Date | Event | Company/Sector | Type | Impact (H/M/L) | Our Positioning | Notes |
|---|---|---|---|---|---|---|
| | | | Earnings/Corp/Industry/Macro | | Long/Short/Neutral | |
```